**Getting a file ID for a local file in Go**

A Claude Managed Agents session refers to a mounted file by its file ID, so a local file such as `data.csv` is uploaded first. In Go, open it with `os.Open`, defer closing it, and place the open file, not its path, in the `File` field of `anthropic.BetaFileUploadParams`. The beta call that performs the upload and returns `file.ID` is `client.Beta.Files.Upload`.

```go
csvFile, err := os.Open("data.csv")
if err != nil {
    panic(err)
}
defer csvFile.Close()

params := anthropic.BetaFileUploadParams{File: csvFile}
file, err := client.Beta.Files.Upload(ctx, params)
if err != nil {
    panic(err)
}
fmt.Println(file.ID)
```